Marta, a market analyst, cancels a research question halfway through in a browser chat, types a sharper one, and then waits far longer than usual for an answer. She wonders whether the app has frozen.

It has not. She is using the Chat SDK × Claude Managed Agents quickstart (`managed-agents/chat-sdk` in anthropics/claude-quickstarts), a research analyst in a chat window. Its Stop button replaces Send while a turn runs, and pressing it only aborts the browser's request. The bridge, the server code that connects the chat to the Managed Agents session, does not watch that signal. Her first turn keeps running server-side, and the message she sent right afterwards queues behind it.

A slow next answer after Stop is therefore expected in this quickstart and should not be read as a hang.